The Python function `classify_support_request`, as deployed in Anthropic's ticket routing example for the Claude API, takes one string, `ticket_contents`, and works through five steps. It builds the classification prompt, sends it to Claude Haiku 5.5, stops with an error if Claude declines, extracts the summary and the intent with regular expressions, and returns both. The prompt text is shortened here.

```python
import re

client = anthropic.Anthropic()
DEFAULT_MODEL = "claude-haiku-5-5"


def classify_support_request(ticket_contents):
    classification_prompt = f"""... <request>{ticket_contents}</request> ..."""
    message = client.messages.create(
        model=DEFAULT_MODEL,
        max_tokens=2048,
        output_config={"effort": "low"},
        messages=[{"role": "user", "content": classification_prompt}],
        stream=False,
    )
    if message.stop_reason == "refusal":
        raise RuntimeError("Claude declined to classify this ticket.")
    summary_and_intent = next(
        (block.text for block in message.content if block.type == "text"), ""
    )

    summary_match = re.search(
        r"<summary>(.*?)</summary>", summary_and_intent, re.DOTALL
    )
    summary = summary_match.group(1).strip() if summary_match else ""

    intent_match = re.search(r"<intent>(.*?)</intent>", summary_and_intent, re.DOTALL)
    intent = intent_match.group(1).strip() if intent_match else ""

    return summary, intent
```